Developers at Antwerp-based shipping firm named their internal tools after the city, giving the freight agent one called `ant__track`. Their attempt to switch on background batch processing returned a 400 error.

The `ant__` prefix is reserved in Claude Managed Agents (beta, header `managed-agents-2026-04-01`), so custom tool names can't begin with it. While an agent has such a tool, updates fail with a 400 error until one sends `tools` without that name. New sessions are refused with a 400 error too when the session's agent has such a tool, or when any agent in `subagents.predefined_agents` or `workflows.predefined_agents` does.

The team should rename or remove `ant__track` in the very update that enables dynamic workflows (the `workflows` setting under `"type": "multiagent_20261001"`, a type Amazon Bedrock doesn't offer), and check the listed agents for the same prefix.